Claude Opus 4.8 (`claude-opus-4-8`) had its fast mode deprecated by Anthropic on October 30, 2026. Fast mode is the option that a Claude API request turns on with `speed: "fast"`. The deprecation notice named one path forward for developers who wanted to keep the option: migrate to Claude Opus 5.5. The announcement covered fast mode on Claude Opus 4.8 specifically, and it scheduled the removal for November 30, 2026.